**Third parties can keep a record of what Claude retrieves**

A website's publisher has its own retention policy, and under it the publisher might keep the URL that was fetched and metadata about the request. This caveat applies even to a Claude Messages API tool that qualifies for zero data retention (ZDR, Legacy or the beta Enterprise Frontier Safeguards kind). The tool is web fetch, `web_fetch`, which hands web content back in the API response and isn't HIPAA eligible. Versions `web_fetch_20260209` and later need dynamic filtering disabled on the tool before ZDR covers them:

```json
"allowed_callers": ["direct"]
```